Somewhere in years of recipe notes, a bakery owner wrote down a rye starter schedule. He wants an assistant to find that note, revise it, and start a fresh one for next season.

He keeps the notes in the Drafts app on his Mac, where each one is a draft. The Claude marketplace lists a plugin called Drafts, a Model Context Protocol (MCP) server that lets AI assistants interact with that app on macOS through AppleScript. Its tools for retrieving, creating, updating, searching and opening drafts include:

- `drafts_get_current`
- `drafts_get_drafts`
- `drafts_get_draft`
- `drafts_create_draft`
- `drafts_update_draft`
- `drafts_search`
- `drafts_open`

His three requests line up with `drafts_search` for finding, `drafts_update_draft` for revising and `drafts_create_draft` for the new note. The names `drafts_get_draft` and `drafts_get_drafts` differ by one letter and are separate tools.